# Support thread: "Can I reach Claude on Amazon Bedrock with only a shell?"

**Asker:** My AWS CLI is configured, and I'd like to send one request to Claude Opus 5.5 on Bedrock without an Anthropic SDK. Where do the keys come from?

**Reply:** Export them from the AWS CLI configuration. The `eval` line below fills in the credential environment variables, and cURL signs with those.

```bash
eval "$(aws configure export-credentials --format env)"

curl https://bedrock-runtime.us-west-2.amazonaws.com/model/global.anthropic.claude-opus-5-5/invoke \
  --aws-sigv4 "aws:amz:us-west-2:bedrock" \
  -u "$AWS_ACCESS_KEY_ID:$AWS_SECRET_ACCESS_KEY" \
  -H "x-amz-security-token: $AWS_SESSION_TOKEN" \
  -H "content-type: application/json" \
  -d '{
    "anthropic_version": "bedrock-2023-05-31",
    "max_tokens": 1024,
    "messages": [{"role": "user", "content": "Suggest a name for a bakery."}]
  }'
```

**Asker:** The JSON has no model in it.

**Reply:** The model sits in the URL path, between `/model/` and `/invoke`, as an inference profile ID (routing prefix, period, base model ID). The host names the region. The body holds `anthropic_version`, `max_tokens` and `messages`.

**Asker:** A colleague got IDs from Boto3 by creating `boto3.client(service_name="bedrock")`, calling `list_foundation_models(byProvider="anthropic")` and printing `modelId` from each item in `modelSummaries`. Can I paste one of those into the path?

**Reply:** Those are base model IDs. Add a prefix that the model takes, such as `global`, because most regions return HTTP 400 for an unprefixed ID. Look at the characters as well. Some IDs end in a colon and a digit, for example `anthropic.claude-haiku-4-5-20251001-v1:0` for Claude Haiku 4.5. Such a path needs cURL 8.9.0 or later to be signed correctly.